**Making Claude batch requests resumable**

A developer who wants the option to continue paused turns from a Message Batch has two settings to make, one for the batch and one for the request. For each request worth continuing, add this entry to its `params`:

```json
"resumption": {"type": "enabled"}
```

Then, every time a batch is created, follow-up batches included, send the beta header `resumption-2026-10-08`. With an SDK, batch creation goes through the beta batch methods. These steps enable the beta feature called Resumable Messages.